`claude-fable-5-2` is accepted as the advisor by every executor model. In the advisor tool, which is in beta, the executor is the model that receives advice, and the advisor is named by `model` in the tool definition. Setting that field to `claude-fable-5-2` brings in Claude Fable 5.2 as advisor without any change of executor. One consequence affects application code: the advice from a Claude Fable 5.2 advisor comes back encrypted. Code that reads the advice text should be checked against the advisor tool's result variants.